`client.organization.federation.issuers.archive()` and `client.organization.service_accounts.archive()` are the Anthropic Python SDK calls that soft-delete a Workload Identity Federation (WIF) issuer (`fdis_...`) or service account (`svac_...`) through the Claude Admin API. Each of them fails with HTTP `400` while a live federation rule, the `fdrl_...` resource that binds an issuer to a service account, still points at the resource. Once the referencing rule has been archived, that reason for the failure is gone. Both calls need an OAuth token with the `org:admin` scope.